An application that wants a conversation summarized at a point of its own choosing, and in the background, has had a Claude API option since September 14, 2026. The Messages API beta released that day leaves the timing to the developer. To use it, include the beta header `compact-2026-09-04` and send the parameter named `compaction` at the top level of the request.